Thinking blocks, text and tool calls can all appear in the reply that Claude sends when it wants a tool run. Continuing that beta conversation from Java means returning the reply as it arrived, thinking included, ahead of the tool results. The Anthropic Java SDK accepts the `BetaMessage` object itself for this, on the beta `MessageCreateParams.Builder` that holds the conversation:

```java
BetaMessage response = client.beta().messages().create(createParamsBuilder.build());
createParamsBuilder.addMessage(response);
```

The builder method that preserves the whole reply is `addMessage`.